Two tokenizers are in use across Claude models, a tokenizer being what converts text into tokens. Claude Sonnet 4.6 and earlier models use the previous one. Claude Mythos Preview and Claude 4.7 and later models use the newer one, which yields approximately 30% more tokens for the same text and contributes to those models' improved performance on a wide range of tasks. The 30% figure is approximate, since the exact increase depends on the content and the shape of the workload.